Pendo exposes everything in Novus, its product for detecting and fixing usability issues, as an audit trail. Chief AI Officer Zain Lakhani said developers looking at a ticket can talk to Novus to work out exact details: where the rage clicks were, where the session replay went blank, and what is happening in the funnel. When Pendo's MCP is called from Claude Code, Pendo spins up a managed agent session behind the scenes, which does that research and returns results.